A GitHub mount, meaning a `github_repository` resource on a session in Claude Managed Agents (beta), brings instructions for the agent along with source files. Skills stored in the repository's `.claude/skills` directory tell the agent how to work, and the platform loads them when the session starts without reviewing them. For that reason the repository sits inside the agent's trust boundary. Limit mounts to repositories you trust. When a repository takes contributions from outside your team, go through its `.claude/skills` directory before you mount it.